**Glossary: thinking terms for Claude API tool-using agents**

**Thinking block.** A content block whose `type` is `thinking`. It holds a signature and, depending on the `display` setting, text about Claude's reasoning.

**Adaptive thinking.** The mode in which Claude skips thinking when it can answer a request directly. It is the most likely explanation for a response without a thinking block. The other three, in falling order of likelihood, are a model that doesn't think until `thinking` is set, a forced tool call, and a mid-loop setting change.

**Forced tool call.** The result of setting `tool_choice` to `any` or to a specific named tool. The response then opens with the call itself, so the expected thinking block is absent. To leave room for thinking, set `tool_choice` to `auto` and let the prompt explain when the tool should be called.

**Mid-loop setting change.** An edit to the thinking setting made while a tool loop is still running. The API can respond by dropping thinking for that request, and it reports no error when it does. The safe moment for such an edit is between turns.

**Progress updates.** Notes written between tool calls by the models that support them. They are delivered as thinking blocks, and those blocks are empty by default. An agent interface that doesn't show progress updates therefore looks idle from one tool call to the next, and showing them resolves this.